Environment variable or method call: a Java developer using Anthropic's SDK with Claude on Amazon Bedrock picks one to supply a bearer token. With `AWS_BEARER_TOKEN_BEDROCK` set, `BedrockBackend.fromEnv()` is enough. Otherwise, pass the token to `apiKey` and a `Region` (from `software.amazon.awssdk.regions`) to `region`:

```java
AnthropicClient client = AnthropicOkHttpClient.builder()
    .backend(BedrockBackend.builder()
        .apiKey("your-bearer-token")
        .region(Region.US_WEST_2)
        .build())
    .build();
```

Either way, the resulting backend goes to the client builder's `backend(...)` method.